Her provisioning script for a theater-script analysis tool registers the company's encryption key and immediately links it to a workspace. A reviewer asks what stops the script if the key was set up wrongly at the cloud provider.

Claude Platform's Admin API has a check for that gap in the customer-managed encryption key (CMEK) flow. The validate call does what **Verify** does in the Claude Console, and it runs between create and attach. In the Python SDK she can halt on a bad result:

```python
client = anthropic.Anthropic()

validation = client.organization.external_keys.validate("ekey_<id>")

if validation.status == "failure":
    raise SystemExit(validation.error)
```

A pass looks like this:

```json
{ "type": "external_key_validation", "status": "success", "error": null }
```

When `status` is `failure`, `error` gives the reason. The check matters because the next step, attaching the key to a workspace, can't be undone.